# Design note: where an SSH remote session's data ends up in Claude Desktop on 3P

Claude Desktop on third-party (3P) generally keeps conversation history on the device alone, which is why deleting it there is unrecoverable. SSH remote sessions are an exception, as are exports and copies that someone made: the remote host also stores these sessions' conversations. A cleanup plan has to account for two machines.

| Data | Machine | Location |
|---|---|---|
| Transcripts | Remote host | `~/.claude/projects/` in the SSH user's home directory |
| Attached files | Remote host | `~/.claude/uploads/` in the SSH user's home directory |
| Copies of transcripts | Device | folders in `~/.claude/projects/` with names starting `ssh-` |
| Feedback reports | Remote host | `~/.claude/feedback-bundles/` |

The last row applies to Claude Desktop 20.3155.0 or later, where **Send feedback** or `/feedback` saves a report on a Code session. The report is a zip file with the user's words and the session's transcript. Claude Code strips known API keys and tokens from it and doesn't send it to Anthropic. For a session over SSH, the file is on the remote host, so it is one more place there that holds the transcript.

Two consequences follow for anyone planning a removal. First, because Claude Desktop copies transcripts to the device, they must be deleted in both places. Second, the app's own delete action isn't enough: removing an SSH remote session in the app leaves its transcript on the remote host.